The `go install` line that first installed `axt-verify` also upgrades it:

```bash
go install github.com/anthropics/axt-verify/cmd/axt-verify@latest
```

After that, run Anthropic's verifier for the Access Transparency transparency log (beta) exactly as you did, with the same `--org`, the same `--state` file and the same schedule. You can upgrade before the log begins writing a new leaf version (entry format). The newer release still rebuilds the earlier leaf versions, so it verifies your log the way the previous release did. Installation requires Go 1.27 or newer.